Sofia maintains a repository in the Model Context Protocol (MCP) project and discovers that its release process has been compromised. Her instinct is to repair it quietly first and tell people once everything is clean.

The MCP project's policy for EU Cyber Resilience Act (CRA) stewardship asks for notice right away. A maintainer who learns of an actively exploited vulnerability or a severe incident, and a compromised release process is a named example, must immediately notify a Core Maintainer or Lead Maintainer in `#security-disclosures` on Discord. The notice runs alongside the repair: maintainers report while they fix the problem and never instead of fixing it. Sofia therefore posts in `#security-disclosures` at once and keeps working on the compromise. She does not contact the Linux Foundation CRA steward herself, because the notified Core Maintainer or Lead Maintainer does that.